The auto mode classifier in Claude Code has a default model, and the `availableModels` allowlist can exclude it. In that case, on v2.1.210 or later, classifier requests that would use the default model run on the session model, or on an Opus model in Fable sessions. On providers other than the Anthropic API, the Opus fallback doesn't consult the allowlist: it runs on the model set in `ANTHROPIC_DEFAULT_OPUS_MODEL`, or on Opus 5 otherwise.